`ZoomSDK.shared().getRawDataController()` is the Swift call that the Zoom plugin's Raw Recording guide uses on macOS to obtain a raw data controller. The controller offers `subscribeAudioRawData`, which delivers PCM audio read through `getBuffer()` and `getBufferLen()`, and `subscribeVideoRawData(forUser: userId)`, which delivers YUV frames for the given user:

```swift
let rawDataCtrl = ZoomSDK.shared().getRawDataController()

rawDataCtrl?.subscribeAudioRawData { audioData in
    let buffer = audioData.getBuffer()
    let length = audioData.getBufferLen()
}

rawDataCtrl?.subscribeVideoRawData(forUser: userId) { videoData in
    let width = videoData.getStreamWidth()
    let height = videoData.getStreamHeight()
}
```